Short on disk space, Kenji replaced a cache folder inside his Claude Code plugin with a shortcut to a larger drive, then committed the whole directory. Checking the marketplace now fails on that plugin.

The folder was `.mcpb-cache`. `claude plugin validate` gives an Error on `plugins[i].source` when a plugin ships a link at or inside a `.mcpb-cache` folder:

```text
<path> is a link. Claude Code may unpack the plugin's MCP bundles through it and write outside the plugin. Delete it.
```

The risk is that files unpacked from the plugin's MCP bundles could follow the link and land somewhere outside the plugin. The rule covers the folder itself being a link and any link placed within it. The fix is to delete the link at the path that the message names. Kenji removes it, commits the change, and runs `claude plugin validate <path>` on the marketplace again.